Marcus, a backend engineer at a logistics firm, is adding a "switch back on" button to an internal dashboard that lists several paused Claude agents. His notes hold an agent ID, an environment ID and a display name for each row, and he isn't sure which value the request needs.

The button should call Unpause Deployment, a beta Claude API endpoint for Managed Agents. A deployment is a configured instance of an agent, and it has an identifier of its own. The endpoint takes exactly one path parameter, `deployment_id`, a string that uniquely identifies the deployment to unpause:

```
POST /v1/deployments/{deployment_id}/unpause
```

In Anthropic's example deployment object, the deployment's `id` is `depl_011CZkZcDH3vPqd7xnEfwTai`, while the agent's ID begins with `agent_` and the environment's with `env_`. Marcus stores each deployment's `id` with its dashboard row and puts that value in the URL.